**Q: We hooked up Slack after finishing setup of the commercial-legal plugin. Do I have to sit through the whole interview again for it to notice?**

No. The cold-start-interview skill in anthropics/claude-for-legal has a flag for this case:

```
/commercial-legal:cold-start-interview --check-integrations
```

It re-runs the availability check for CLM, e-signature, document storage and Slack, then updates `## Available integrations` in your practice profile at `~/.claude/plugins/config/claude-for-legal/commercial-legal/CLAUDE.md`. It does not re-interview you. The flag is intended for any time you connect or disconnect an MCP and want the plugin to notice without rerunning the full setup.